# How to place a worker that serves tools from an internal MCP server

Suppose a private MCP server fronts an internal API behind your firewall, and a Claude Managed Agents agent needs its tools. Self-hosted sandboxes (beta) offer one way to arrange this. An environment worker, the process you run to execute the agent's tool calls, can serve custom tools that you define, and those may come from an MCP server within your network.

1. **Choose how the tools are exposed.** Wrapping the MCP server as custom tools that the worker serves removes the need for an MCP tunnel. A tunnel is the alternative: it controls how Anthropic reaches MCP servers in your network, and a self-hosted session can use tunneled or public MCP servers.

2. **Pick the sandboxing platform.** The worker is not bound to any single provider, so any sandboxing platform is a candidate.

3. **On Kubernetes, use the Helm chart.** The chart that Anthropic describes for running sandboxes on Kubernetes is the path for teams with a cluster.

4. **With a sandbox vendor, check for its guide.** Vercel, Superserve, Namespace, Modal, GKE Agent Sandbox, Fly.io, E2B, Daytona, Cloudflare, Blaxel, and AWS Lambda MicroVMs each publish one for their own platform. A platform missing from that list can still host a worker.

Serving tools from the worker changes where they execute. The inputs and outputs of those calls still flow to Managed Agents on Anthropic's side, because the model needs the results to determine what to do next.